Backups and logs are retained, which is why a processor cannot honor a very short data deletion deadline in a customer's Data Processing Agreement. Two steps are set for Claude in that situation: use the playbook's position on deletion on termination, and put a backup rotation carveout on record. This reasoning and response form one row of the processor-side defensive review in `dpa-review`, a skill that Anthropic publishes in the privacy-legal plugin of its claude-for-legal repository.